During a supplier call run through her company's Windows meeting tool, a purchasing manager saw the translated text fail, and she reported it. Rashid, the support engineer, wants the app to notice such failures and record which languages were involved.

The Zoom Windows Meeting SDK has a callback for this in `IClosedCaptionControllerEvent`, the event interface for captions and live transcription. `onLiveTranscriptionMsgError` is called when a translation error occurs. The Zoom plugin's Windows captions guide gives its declaration:

```cpp
virtual void onLiveTranscriptionMsgError(
    ZOOMSDK::ILiveTranscriptionLanguage* spokenLanguage,
    ZOOMSDK::ILiveTranscriptionLanguage* transcriptLanguage
) override;
```

It receives two arguments of the same type, `ILiveTranscriptionLanguage*`. The first is named `spokenLanguage` and the second `transcriptLanguage`. Because the types match, Rashid has to keep the order straight when he writes his override. With it in his listener class, the app has both language objects in hand at the moment of the error.